The config file for linking Claude to a climbing-gym chain's membership tools names a stored credential that doesn't exist in the cluster yet. It's the connect token of a Claude Enterprise MCP tunnel, which an Owner created in claude.ai, and the Helm values refer to it with `connectTokenSecret: tunnel-connect`.

The developer creates a dedicated namespace, then creates the Secret by pasting the token when prompted. The command pipes the token to `kubectl`, which stores it under the key `connect-token`. Run it in bash or zsh:

```bash
kubectl create namespace mcp-tunnel
(
  printf 'Connect token: '; read -rs TOKEN; echo
  [ -n "$TOKEN" ] && printf %s "$TOKEN" |
    kubectl -n mcp-tunnel create secret generic tunnel-connect \
      --from-file=connect-token=/dev/stdin
)
```

Success shows as `secret/tunnel-connect created`. If the install has a name other than `mcp-tunnel`, substitute it as the namespace in both commands.